**Which skill answers which question? A decision guide for Anthropic's sales plugin**

The sales plugin in Anthropic's knowledge-work-plugins repository runs a skill when a request matches it, or when the skill is named directly. This guide matches common sales questions to skills.

**Is the pipeline healthy?** Choose `pipeline-review`, which works through the pipeline one stage at a time and covers coverage, aging, conversion and at-risk deals.

**Are the opportunity records in good order?** That is the job of `crm-hygiene-check`. It is a read-only audit that looks for missing fields, stale dates and stage mismatches.

**Why are deals being won or lost?** Use `win-loss-review`. Its material is recently closed deals, and it draws out where deals are lost, the common objections and what wins.

**Is this company a good fit?** Ask `account-research`. It supplies an overview of the company, recent news, likely priorities and fit against your ideal customer profile (ICP), and it checks your CRM to see whether the company is already there.

Questions about existing customers go to the three skills grouped under "Customers":

- **How is this customer doing?** `customer-health` runs a health check and prepares for a QBR (quarterly business review), covering relationship, engagement, risks and value delivered.
- **What have customers said about a topic?** `customer-voice` pulls direct, attributed quotes from call transcripts and email.
- **Which contracts are coming up?** `renewal-radar` shows upcoming renewals with their timing, risk and uplift potential.